`session.error` reports an error that occurred while a Claude Managed Agents (beta) session was processing. The event includes a typed `error` object, and that object contains a `retry_status`. Field names vary across the SDKs. C# and Go use `Error` for the object and `RetryStatus` for the field, while Java and PHP write the field as `retryStatus`.